Valid values for `organization_id` in the Claude Enterprise Plugins API come in two forms. One is the organization UUID displayed in claude.ai's settings. The other is the `org_`-prefixed form of that ID. The parameter goes in the query string of a `GET` request to select a linked organization under the same parent. A value that is neither a UUID nor an `org_` ID gets a `400` response.